Working from memory, a Python developer at a yacht charter agency types `agent_id=` next to `environment_id=`, because matching names seem natural. He is trying to start a conversation from code with the packing-list agent that he built and tested in the browser.

The names do not match. In the Python SDK, a Claude Managed Agents session is created with `client.beta.sessions.create(...)`, where the agent ID goes in `agent`, the environment ID goes in `environment_id`, and `title` names the session. Both IDs are copied from the Claude Console. With `client` as the SDK client and example IDs:

```python
session = client.beta.sessions.create(
    agent="agent_01J8XkN5uT3vHpLqRfWdY2",
    environment_id="env_01K2mPsT7hNwR4jXuLvCqD8",
    title="My first session",
)
```

Managed Agents is in beta on the Claude API and Claude Platform on AWS, with `managed-agents-2026-04-01` as its required beta header.